**Bootstrap server delivers our gateway URL, but Claude Desktop ignores it. Why?**

Check the origin. In Claude Desktop on third-party (3P), `inferenceGatewayBaseUrl` is a string key, available since 1.2581.0, that holds the full URL of the inference gateway endpoint. It is origin-pinned: when a bootstrap server delivers the URL, it must share the origin of `bootstrapUrl`, or the app drops it.

The limit is lifted when `bootstrapOidc` is set. It also doesn't apply to a value set in an MDM profile, the local configuration file or the Enterprise Admin Console, so setting the URL in one of those places avoids the check. The key is also consent-required, so a bootstrap-delivered value may be waiting for the user's approval.